**Lifecycle of a Message Batch in the Claude PHP SDK, start to finish**

*Before I write any code, I'd like the big picture. I have a nightly job that will tag product listings with Claude. Which calls does a batch go through in PHP, and in what order?*

There are three, all on `$client->messages->batches`. First, `create(requests: [...])` submits the batch. Second, you poll `retrieve($batch->id)` until `processingStatus === 'ended'`. Third, `resultsStream($batch->id)` yields the results, one entry at a time.

```php
$batch = $client->messages->batches->create(requests: $requests);

while ($client->messages->batches->retrieve($batch->id)->processingStatus !== 'ended') {
    sleep(30); // any interval you choose
}

foreach ($client->messages->batches->resultsStream($batch->id) as $entry) {
    echo $entry->customID, ': ', $entry->result->type, "\n";
}
```

The entries arrive in any order, so your job should tie each one back to its listing through `$entry->customID`.